**Q: A friend mentioned that Claude Academy's AI Fluency for Creative Work course covers "Diligence." I assumed that was one final review. Is it?**

It is three checks, not one. The course lists them as Creation Diligence, Transparency Diligence and Deployment Diligence, and their shared purpose is to help you delegate to AI responsibly. They pair with Delegation, the process of deciding what work to hand over, which has three components of its own: Problem Awareness, Platform Awareness and Task Delegation. In the Delegation and Diligence lesson, you work through all three Diligence checks, and afterward you reflect on which one you felt like skipping and what that reveals.